**New maintainer of a Claude client library here. Our test suite never sets `prefix_mismatch_behavior`. Should it, and to what value?**

Set it to `"error"` in your tests. That value gives the error on every Claude model with preserved thinking, so a test catches the library invalidating thinking whichever of those models it targets. The error in question relates to the Claude API's prefix check, which a request fails when a change to the system prompt, tools or an earlier message has invalidated the thinking after it. The advice applies equally to proxies and gateways, since rewrites in any such layer change the caller's history. A useful test case is a conversation containing a `role: "system"` message, which the library must leave in place.